**Are design systems in Claude included on the Free plan?**

*I assumed that because Claude Design works on my Free account, design systems would come with it. Am I missing a menu somewhere?*

You aren't missing a menu, because the two have different plan lists. Claude Design is available on Free, Pro, Max, Ultra, Team, and Enterprise plans. Design systems are available on Pro, Max, Ultra, Team, and Enterprise plans, and Free isn't on that list. To use design systems, you need to be on one of those five plans. They are also in beta on each of the plans that offer them.